After round four of tuning a parts-lookup assistant for bicycle shops, a developer updates her summary page by copying scores from the terminal. Two digits get swapped, and the page names the wrong variant as the winner.

In a Claude hillclimb, where prompt variants are scored round by round, a custom results page never has a number typed into it. The order is fixed: run the report builder first, then compute every number from the files. Those are `results.jsonl`, `_state.json` for the split and the best variant, `errors.jsonl`, and `vN/change.*` for each variant's change. Per-case scores come from `trajectory/scores.tsv`, which the builder writes. Her build script reads "best" from `_state.json` each time it runs, so the marked winner follows the data and the page can agree with the builder's `report.html`.